A product manager has engineering time for one speed-up of his team's Claude API agent this sprint: loading the obvious first lookup ahead of time, or returning more rows per lookup. He wants numbers.

The Claude Cookbook's latency eval, published November 2, 2026, tested both on an insurance desk agent running Opus 5.5 at medium effort. Prefetch, where code makes the model's first tool call and places the result in the first user turn, cut calls per task from 3.5 to 2.4 and p50 (median) latency by 13%, from 6.2 to 5.3 seconds. Bigger pages, which doubled the rows per lookup, cut calls from 3.5 to 3.3 and p50 by 10%, to 5.5 seconds. Neither changed p90 latency (the slower tail) or accuracy significantly, so neither should be counted on for the slowest tasks. Latency varies with service conditions between runs.